**Is anybody in the MCP community actually working on how vulnerabilities in the SDKs get disclosed?**

Yes. "SDK vulnerability disclosure" is on the discussion agenda of the Model Context Protocol (MCP) Security Interest Group, and its status is "In progress". The champions are the group's facilitators, Den Delimarsky and Paul Carleton, both of Anthropic. Of the five topics currently listed, this is the only one marked in progress and the only one that has a champion; the other four are open. The group also works with the SDK maintainers on coordinated handling of SDK security advisories and on security defaults across SDKs.